**For engineering managers: three questions before approving a Claude API speedup**

A proposal that claims to make a Claude API feature faster can be checked against the standards of `/claude-api latency-optimize`, the claude-api skill's latency workflow, without reading any code.

**1. "What evidence comes from our own workload?"** Two pieces are required: an eval result (the project's quality test) showing that quality held, and a measurement showing that the wait fell. "Everyone knows caching helps" supplies neither. Caching, streaming and limits get no exemption, because every workload differs.

**2. "Was the no-cost part tested too?"** Engineers sometimes treat a change that leaves the bill unchanged as harmless. The phrase "adds no cost" covers dollars only, and no change is free, safe or unable to alter answers until the eval says so. If the project has no eval, expect the changes to be presented as proposals, with timings labeled "quality not checked".

**3. "What do we get without paying more?"** The report should give seconds, quality and cost together. When the headline gain depends on extra spending, the result of the no-added-cost changes on their own belongs beside it, so that the paid portion can be judged separately.

A manager is free to shape the rest: which changes are examined, how deep the work goes, how often the team hears back, the form of the answer and the stopping point. The work also adapts to the project's existing ways of testing and measuring. What cannot be waived are the six ground rules: proof by eval and measurement, comparison within one run, honest null results, separate approval for spending and for committing, changeable facts taken from freshly fetched pages, and joint reporting of seconds, quality and cost.